**I follow a couple of consumer brands and some stocks, and a friend mentioned the LunarCrush plugin for Claude. I had the impression it only covers crypto. Is that right?**

No, its stated coverage is wider than crypto. According to its Claude marketplace listing, the LunarCrush plugin gives access to comprehensive social analytics and market intelligence for four kinds of subject: companies, brands, stocks, and cryptocurrencies. Cryptocurrencies are one of the four, and the brands and stocks you follow fall into two of the other categories. The listing says this information comes through LunarCrush's AI-data platform.